CLAUDE.md, the project context file that Claude Code includes in every conversation, should document a team's testing requirements, its commit message format and any approval steps, according to Anthropic's guide on CLAUDE.md files dated November 25, 2025. The guide's reasoning is that when Claude knows the workflow upfront, it structures its work to match the team's actual process rather than guessing.